Wen runs a telemetry collector inside the same pod as the Claude apps gateway and has always addressed it as `localhost`. After the team moved to having the forward proxy handle hostnames, the exports to that collector are refused.

The cause is proxy-only egress (v2.1.277 or later, turned on with `CLAUDE_GATEWAY_PROXY_IS_EGRESS_BOUNDARY=1`). While it is active, the gateway refuses `localhost`-style names. Turning on `CLAUDE_GATEWAY_ALLOW_LOOPBACK` or adding a `NO_PROXY` entry is no workaround, since either keeps the mode off.

Wen instead gives the collector an address the proxy can reach. An identity provider on the pod's own loopback would need the same treatment. She then updates the proxy to allow every destination the gateway needs, and that includes her internal collector as well as any host configured by IP address.